# Briefing: Access and Usage in the Zoho CRM Connector for Claude

**Purpose of the connector.** The Zoho CRM connector, listed in the Claude marketplace, connects Claude to a user's Zoho CRM. The listing describes the access as secure and says the user can read, update, and configure the CRM by conversing with Claude instead of working through screens and menus.

**Sign-in.** Users sign in with OAuth.

**Scope of action.** Every action follows the signed-in user's Zoho CRM role and permissions. In the listing's words, "Claude can only do what your account allows." A change that the user's account is not permitted to make is therefore also unavailable to Claude when it acts for that user.

**Usage accounting.** The connector's calls draw on the user's existing allowance, because they count toward the user's Zoho CRM API credits.

**Tool names.** The listing shows four tools for the connector: `ZohoMCP_listTools`, `ZohoMCP_getFeatures`, `ZohoMCP_getSchema`, and `ZohoMCP_executeTool`.

**Summary for reviewers.** Authentication is by OAuth, authorization comes from the user's own role and permissions in Zoho CRM, and usage is counted against Zoho CRM API credits.